For one Messages call whose result should be confirmed as completely well-typed, the Anthropic Java SDK lets you request the check either inside `create()` or after it. Inside, a second argument follows the `MessageCreateParams` object (`params`) passed to the `AnthropicClient` (`client`):

```java
import com.anthropic.core.RequestOptions;
import com.anthropic.models.messages.Message;

Message message = client
    .messages()
    .create(params, RequestOptions.builder()
        .responseValidation(true)
        .build());
```

That argument is a `com.anthropic.core.RequestOptions` instance with response validation enabled. The other form leaves the arguments alone and chains a method onto the result, as in `Message message = client.messages().create(params).validate();`.